Birders log sightings by chatting with an app built on `claude-opus-4-8`. When someone joins a survey partway through an outing, the app must begin asking for scientific names. The developer has tried two workarounds: editing the system prompt, which wiped out cache hits, and gluing the rule onto the user's next message, which delivers it as mere user text.

A mid-conversation system message in the Messages API avoids both drawbacks. Append it to `messages` where the rule starts to matter:

```json
{
  "role": "system",
  "content": [
    {"type": "text", "text": "Include the scientific name for every species."}
  ]
}
```

The top-level `system` field sits at the very beginning of the prompt, so changing it invalidates the cache for everything after it. Appending leaves that beginning intact, and the next request still reads it from cache. The rule is also applied as a system instruction.